The new unified Claude experience, available on Claude Enterprise plans, combines chat and Cowork on web, desktop, and mobile. Members don't pick between chat and Cowork before starting. Each conversation begins as a chat. When the task needs to run code or work with files, Claude carries the same conversation into a Cowork cloud session, an isolated cloud sandbox that Anthropic manages, and then hands back the finished work for review. Members aren't asked to switch modes along the way.